When a customer service rep has a rush or expedited order in Infor M3, the job involves capturing and creating the order, checking credit, stock and supply, and then meeting the requested date or saying honestly that it cannot be met. The Infor Industry AI for Claude plugin assigns this work to its m3-customer-service-rep component.